**Trimming the tools that come from outside the built-in set**

Built-in tools are only part of what a Claude Managed Agents (beta) agent can hold, and the rest needs the same trimming. For tools your own application executes, called custom tools, check the input of every call and limit what each tool can touch. For MCP servers, drop the ones that go unused. On those that remain, the agent receives every exposed tool unless you say otherwise. To allow only named tools and keep later additions off, set the MCP toolset's `default_config.enabled` to `false` and enable each needed tool.